**Q: Is there a way for my Claude Code mod to supply a tool's output itself, so the real tool never runs?**

Yes. In a `tool.call` hook, the handler that fires when Claude Code is about to run a tool, return an object with a `result` field and don't call `next`. The hook has then answered the call itself.

For a built-in tool, give `result` the shape that the tool's own result has in the types for your build of Claude Code.

Two things don't happen when a hook answers this way: no permission prompt appears, and the tool doesn't run. The result you return is all Claude learns about what happened, so put in it whatever Claude needs to know.